`0.0.0.0/0` placed in `upstream.allowed_ips` disables SSRF (server-side request forgery) protection entirely in the proxy of an MCP tunnel on Claude Platform. That setting lists the ranges the proxy may dial for upstream MCP servers, and this CIDR covers every IPv4 address. Avoid it outside of local testing. For a legitimate upstream outside RFC1918 space, add the narrowest covering CIDR. MCP tunnels are in research preview.